**Field notes: measuring a staging load test on Claude Platform (Python SDK)**

We run three workspaces in our Claude Platform organization so that experiments stay clear of live traffic. Development has lower rate limits for testing and experimentation, Staging has production-like limits for pre-production testing, and Production has full rate limits plus monitoring. After a week of load tests in Staging, I wanted tokens per day for that workspace alone.

The Usage and Cost Analytics API provides this through `client.beta.organization.analytics.usage.list`:

```python
import anthropic

STAGING = "wrkspc_01JwQvzr7rXLA5AGx3HKfFUJ"

client = anthropic.Anthropic()

rows = client.beta.organization.analytics.usage.list(
    starting_at="2026-09-01T00:00:00Z",
    ending_at="2026-09-08T00:00:00Z",
    time_bucket_width="1d",
    workspace_ids=[STAGING],
    group_by=["workspace_id"],
)

for row in rows:
    print(row.starting_at, row.group.workspace_id, row.usage.total_tokens)
```

My first draft needed three corrections, which I'm recording for teammates:

- I had passed the workspace ID as a bare string. The `workspace_ids` parameter expects a list of `wrkspc_` IDs, hence the brackets around `STAGING`.
- I had copied the plural name into the grouping. The value inside the `group_by` list is the singular `"workspace_id"`.
- I had looked for the ID and token count directly on the row. They are one level down, under `row.group` and `row.usage` respectively, while `starting_at` is on the row itself.

With `time_bucket_width="1d"` over September 1 to September 8, 2026, the output is a daily series for the week. Running the same call with the Production workspace's ID gives a comparable series for live traffic.